Letter case matters when a Terraform configuration lists the custom tools whose results may, or may not, supply URLs to a Claude Managed Agents agent's web_fetch tool. Tool names are compared exactly, which makes upper and lower case letters different. In the Anthropic Terraform provider's `anthropic_beta_agent` resource, this rule applies to the `only.tools` and `except.tools` lists under `web_fetch.url_sources.client_tool_results`, where every entry requires one string attribute, `name`. Here `tool_b` stands for a custom tool spelled exactly that way:

```terraform
client_tool_results = {
  except = { tools = [{ name = "tool_b" }] }
}
```